# Relocating the job that edits the IP allowlist

Automation sometimes has to move to a new build platform with new outbound addresses. When that automation maintains a Claude Console organization's IP allowlist through the Admin API (beta, `anthropic-beta: admin-ip-allowlist-2026-10-22`), both its credential and its address change.

**Credential.** If the new platform has an identity provider, the job can use a short-lived token through WIF and avoid a stored key. This matters because a credential that can replace the list can admit all IPv4 addresses, or block every covered system other than its own, production API traffic included. Keys that remain necessary belong in a secrets manager. Delete unused ones, including Console Admin API keys created before the team adopted this API.

**Address.** Treat the move like any range migration. Add the new platform's range while keeping the old one, wait about 15 minutes, and confirm that the apps and traffic being moved work from there. The allowlist endpoints reflect changes within seconds, so the job's own successful read proves nothing about other traffic. Move the traffic, then remove the old range from an address that remains on the list.

Turning the allowlist off for the move carries its own risk. In that state a stolen credential can edit the list from any address, and the edited list applies on re-enabling. Review the ranges before turning it back on.

**First-run failures.** A 404 suggests that the beta header was dropped, the access token has no `org:admin` scope, or the credential doesn't fit the organization type. Individual Claude Console accounts and organizations that can't use the endpoints see 404 too. A 401 points to a credential that is missing, invalid, scoped to a workspace, or created for a parent organization. A plain 403 can mean the linked account's role can't manage the allowlist. With an Enterprise Admin API key, it can mean a missing scope.